**Does the trust policy message prove that I built the IAM roles wrong?**

*First failed check starts with "Anthropic could not assume the verify role". The rest say a role "must have the setup template's trust policy".*

It doesn't prove that. **Test setup** for Enterprise Frontier Safeguards (EFS, in beta) customer-owned storage on Amazon S3 can show this group of failed checks even when the bucket and roles were created exactly as described.

Answer two questions before you change anything. Do your IAM roles have fixed names, such as `anthropic-efs-ingest`? Has this bucket ever passed **Test setup**? Fixed names on a bucket that never passed point to an earlier setup file. Otherwise, check the file, values and command that you deployed with.